Manatal's plugin for Claude has tools for jobs and for matches, which pair candidates with open roles. On the job side are `create_job`, which creates a job, and `get_job`, which retrieves one. For matching, the plugin provides `get_match` to retrieve a match and `list_match_stages` to list match stages.